**Can you list the Claude apps and plans that Access Transparency leaves out? I keep mixing up the API and the chat products.**

Two groups are excluded from Access Transparency, the feature that logs human views of your content by Anthropic personnel.

The first is Claude for Enterprise and Claude Apps: claude.ai Enterprise seats, Claude for Work, Cowork and Claude in Chrome. The second is the consumer plans: Claude Free, Pro, Max and Ultra.

The feature covers eligible prompt and response content sent through the Claude Messages API or Claude Code sessions. Conversations in the excluded products produce no `anthropic_access` activities in your Compliance API Activity Feed, even when Access Transparency is enabled for your organization.